An early removal, when a certificate option change on a Claude Enterprise MCP tunnel calls for one, has two parts. Begin by removing any added hosts of the first install. Next, remove the first install itself, with that install's own name and directory. As part of the removal, an Owner revokes the install's certificate authority (CA), provided that nothing else uses it.